On four of their five rates, Claude Sonnet 5, Claude Sonnet 5.5 and Claude Sonnet 5.6 are identical: $2 base input, $2.50 for 5-minute cache writes, $4 for 1-hour cache writes and $10 output, in USD per million tokens (MTok). The fifth rate, for cache hits and refreshes (reads from the prompt cache), separates them. Claude Sonnet 5 uses the standard 0.1x multiplier on base input and charges $0.20. Claude Sonnet 5.5 and Claude Sonnet 5.6 use 0.05x and charge $0.10.